A founder of a small logistics software company has no sales team yet. She spends her evenings hopping between browser tabs to find potential buyers, look up their contact details, and plan her outreach messages. She wants one place to do all three jobs.

Unify, a plugin listed in the Claude marketplace at claude.com/marketplace/plugins/unify, addresses this. Its listing describes it as a way to "Find, enrich, and sequence prospects from 40+ data sources." Prospects are the potential buyers. Enriching means adding details such as verified emails and phone numbers to a contact, and a sequence is a series of outreach steps. The listing says all three happen in one chat.

To begin, she opens the Unify page in the marketplace and selects "Add to Claude," which connects Unify to Claude.